**Q: I assumed the MCP server behind the Unleash Feature Flags plugin is a remotely hosted one that I'd have to track down separately. Is that how it works?**

No, on both counts. The Unleash Feature Flags plugin for Claude Code comes with the Unleash MCP (Model Context Protocol) server bundled, so it is part of what the plugin includes. The Claude marketplace listing also marks that server as "Runs on your computer", meaning it runs on the user's own machine. This bundled server is what backs the plugin's skills, `featureops` and `migrate-gitlab-flags`, as they evaluate risk, create and wrap flags, plan rollouts, clean up stale flags, and migrate flags from GitLab.